**Why does the EFS bucket policy let `s3.amazonaws.com` write objects? That looks like a hole.**

It's a narrow grant that lets S3 deliver inventory reports. In the policy for an Enterprise Frontier Safeguards (EFS) customer-held S3 bucket on Claude Platform, the `S3DeliversInventoryReports` statement allows `s3:PutObject` only under `inventory/` and `safeguards-data/inventory/`, with these conditions:

```hcl
Condition = {
  StringEquals = {
    "aws:SourceAccount" = local.account_id
    "s3:x-amz-acl"      = "bucket-owner-full-control"
  }
  ArnLike = { "aws:SourceArn" = local.bucket_arn }
}
```

The write must originate from the same AWS account and the same bucket, and use the ACL `bucket-owner-full-control`. Separately, the `RequireTls` statement denies all S3 actions on the bucket and its objects, for every principal, when `aws:SecureTransport` is `false`.